**Q: We've shipped on the Claude API for a while and already cope with multi-tool responses. If I move our slowest tool to background execution, must it be the only call in its response?**

It doesn't need to be alone. Async tools combine with parallel tool use: when one Claude response calls several tools, some of those tools can be async. An async tool is one whose work continues in the background while the conversation goes on.

Take a response that calls both a slow `run_tests` and a quick `list_packages`. Your loop answers the quick call right away. It answers the slow call with a running result, then sends the final output later as a late result.

Two conditions apply. Confirm that your model is among those that support async tools. The SDK's tool runner doesn't support them, so your loop calls the Messages API directly.